Two small conveniences reached Claude Desktop on 2026-08-06 in v1.26832.0. Ending voice mode in the chat composer became possible from the keyboard, by pressing Esc. Opening the create-project dialog became possible from inside the "Add to project" menu, through a new option there labeled "Start a new project".